Twenty-four tools appear on the Claude marketplace page of one business analytics plugin. The set includes `pickModel`, `pickTopic` and `listBranches`, along with `runQuery`, `runSavedQuery`, `getData` and `askOmni`. All seven belong to Omni Analytics, the plugin for Claude described as a way to ask questions about a business through Omni's semantic model.